**Confirming a stored secret without displaying it**

A junior site reliability engineer has just stored two values for Claude Code's self-hosted Agent Proxy: an API token and a base64-encoded private key. To see whether they saved properly, her habit is to print each file to the screen.

Secret values for the proxy should be checked without printing them, and the check should run as the proxy's account. For the token, she looks at the value's size and compares it with what she expects.

For the private key, she decodes the file and passes it to OpenSSL, replacing `<file>` with the stored file's path:

```bash
base64 -d <file> | openssl pkey -noout -passin pass:
```

With these two checks she verifies both values, and neither one appears in her terminal.